Support agents at a software company take Zoom calls inside their ticket dashboard. Several have told Henrik, who owns the dashboard, that the video should not be locked to one size.

Zoom Meeting SDK Web Component View, the Promise-based mode that embeds a meeting in a container element, has a setting for this. The Component View skill in the partner-built Zoom plugin for Claude (anthropics/knowledge-work-plugins) makes the embedded video resizable by setting `isResizable` to `true` in the `video` object under `customize`:

```javascript
customize: {
  video: {
    isResizable: true
  }
}
```

`customize` is the same `client.init()` option that carries the initial size under `video.viewSizes`. Henrik adds it next to `zoomAppRoot`, the option that points to the element holding the meeting:

```javascript
await client.init({
  zoomAppRoot: element,
  customize: { video: { isResizable: true } }
});
```